A logistics firm's security team wants Claude's verified access for cybersecurity work on the firm's cloud accounts. Their admin, Priyanka, manages everything through AWS and Google Cloud, and she expected to finish the job inside those cloud consoles alone.

The access comes from the Cyber Verification Program (CVP), and using it on a cloud provider requires linking each cloud account in the Verification Portal. The thing to link is an AWS account, a Google Cloud project, or an Azure subscription, depending on the provider. Priyanka has an AWS account and a Google Cloud project, so she links both. She also needs an Anthropic account to use the Verification Portal, and that requirement holds even for an organization that only uses a cloud provider. The Cyber Verification Program article in the Claude Help Center gives the linking steps for each platform.